# Release checklist: compatibility fields for a Claude Code plugin

Before publishing a Claude Code plugin, review these keys in its manifest, `.claude-plugin/plugin.json`.

```json
{
  "name": "deploy-tools",
  "version": "1.3.0",
  "defaultEnabled": false,
  "engines": { "claude-code": ">=2.1.400" },
  "dependencies": ["secrets-vault"],
  "network": { "hosts": ["api.example.com"] }
}
```

1. **Change `version`.** Users remain on the version string you set until you edit it. The pin doesn't apply to a plugin with a `command` source, to a plugin from a marketplace hosted on claude.ai, or to one loaded in place from a marketplace added from a local path.
2. **Choose the starting state.** `defaultEnabled` is `true` unless you say otherwise. With `false`, the plugin doesn't start enabled for a user who hasn't set it.
3. **Decide on `engines`.** It states the Claude Code versions the plugin works on, as a semver range under the `claude-code` key, and it requires Claude Code v2.1.323 or later. Leave it out if the plugin must keep working on v2.0.15 through v2.1.75, since those versions reject a manifest containing it with an `Unrecognized key` error.
4. **List prerequisites.** `dependencies`, an array of strings or objects, names the plugins that must be enabled for yours to work.
5. **Declare hosts.** `network` records the hosts the plugin reaches, in `sandbox.network.allowedDomains` syntax, and requires Claude Code v2.1.328 or later. `claude plugin validate` lists those hosts, but the field neither allows nor blocks any of them.
6. **Check prompts and channels.** The `userConfig` object defines the values Claude Code asks the user for when the plugin is enabled. The `channels` array of objects declares the message channels the plugin provides, and each one is bound to one of the plugin's own MCP servers.